`after_id` and `before_id` are the two optional pagination cursors of the List Workspaces endpoint (`GET /v1/organizations/workspaces`) in the Claude API's beta organization API. A cursor is the ID of an object that marks a position in the list. With `after_id`, the response is the page immediately after that object; with `before_id`, it is the page immediately before it. One exception applies: `before_id` isn't accepted together with the `user_profile_ids[]` filter.

```bash
curl "https://api.anthropic.com/v1/organizations/workspaces?after_id=wrkspc_01AbCdEfGhJkLmNpQrStUvWx" \
    -H 'anthropic-version: 2026-10-21' \
    -H "Authorization: Bearer $ANTHROPIC_API_KEY"
```